The Model Context Protocol (MCP) feature lifecycle policy applies to features of the MCP core specification. That term covers five kinds of things: protocol messages, capabilities, transports, schema types, and normative behavioral requirements. The policy does not define how the specification document itself moves through its Draft, Current, and Final revisions. That revision lifecycle is a separate subject, defined in the MCP versioning guide.